A greeting-card printing service has Claude draft verses, and a C# worker must pass just the wording to the layout step. The developer treated `response.Content` as a string at first, then found that it is a collection of blocks and began writing type checks by hand.

A LINQ chain replaces those checks. In the Claude API C# SDK, `response.Content.Select(b => b.Value)` takes the underlying value of every block, and `.OfType<TextBlock>()` keeps only the text blocks, dropping any other kind. The words are in each block's `.Text`. The file needs `using System.Linq;` in addition to `Anthropic` and `Anthropic.Models.Messages`.

```csharp
var response = await client.Messages.Create(new MessageCreateParams
{
    Model = "claude-opus-5-6",
    MaxTokens = 1024,
    Messages = [new UserMessageParam { Content = "Write a four-line birthday verse." }],
});

foreach (var text in response.Content.Select(b => b.Value).OfType<TextBlock>())
{
    Console.WriteLine(text.Text);
}
```